Jin is writing a log parser for a fintech team and needs to know which fields describe the server's record of a worker's hold on a job. In the Claude API's beta Environments reference, that record is the `BetaWorkLeaseState` object, a work item's lease as the server holds it. It has four fields:

- `last_heartbeat`: the RFC 3339 timestamp of the stored heartbeat, or null if there has been none.
- `lease_extended`: a boolean.
- `state`: the current state of the work item.
- `ttl_seconds`: a number giving the TTL (time to live) of the lease.

Because `last_heartbeat` is a string or null, Jin's parser has to accept a null there before trying to read a timestamp.